**Difficult questions and the thinking dial**

A startup builds a patent landscape assistant on the Claude API. Its questions require long investigations across many documents, so the developer reasons that hard questions must need maximum deliberation and never tests anything cheaper.

Difficulty alone does not settle the matter. Effort (`output_config.effort`, on Claude models that expose the parameter) scales thinking and tool-call depth, but hard work does not automatically need a high level. On one deep-research benchmark, the published scores were nearly level across `low`, `medium` and `high`, while cost per task climbed.

Only an effort sweep on the assistant's own workload shows whether more effort still buys accuracy. A sweep runs the same sample requests on the same model, byte-identical except for `output_config.effort`, with each level in a separate session. The sample should include a known hard case, and close results call for repeat trials, since a task or two of difference is noise.